A yoga studio owner knows she paid several guest instructors last year, yet the search for contractors flagged in her books comes back nearly empty. She never marked anyone when adding them. The guide for the tax-season-organizer skill, in Anthropic's small-business plugin, lists this as a common issue: many QuickBooks users do not tag vendors as 1099-eligible. A thin result may therefore reflect missing tags. If the `1099 eligible` filter returns few or no results in year-end mode, the skill tells Claude to pull all vendors with significant payment totals. The user or the accountant then classifies them. Claude is also told to note this in the output, so the studio owner knows that the list is wider than the tagged vendors and still needs sorting.